A `deny` verdict in Inference hooks for Claude Enterprise has three effects. The request is rejected, the denial is recorded in the organization's Activity Feed, and the user is shown a blocked-by-policy message. That message has two parts in a fixed order: first the `deny_reason` that the organization's AI security server supplied for this request, then a standing message configured by administrators, such as who to contact. Where administrators have set no standing message, a built-in default directs the user to contact them.